Chronograph, a portfolio monitoring and analytics company serving institutional private equity investors, reached full adoption of Claude within its workforce. Anthropic's case study on the firm's use of Claude Enterprise puts employee adoption at 100% across all 150+ team members. It gives a second figure for how often staff return to the tool: daily active usage stands at 80%.